**Catastrophic deletes in commands with shell substitution in Claude Code**

A removal such as `rm -rf ~` is just as destructive when the command around it contains `$(…)`, backticks or `<(…)`. As of version 2.1.208 (July 14, 2026), Claude Code prompted for catastrophic removals in commands with those constructs exactly as it did for the plain command. The two settings in which this new prompt applied were auto mode and the `--dangerously-skip-permissions` flag.